The owner of a climbing gym has a model that recognises people on the wall. She wants to try it on a few still photos first, then point it at the live camera by the front desk.

Running a trained model on new input is called inference, and the Ultralytics YOLO plugin for Claude has a skill for it, `yolo-inference`. The skill is for testing, running or deploying YOLO inference in Ultralytics Platform or in code, on images, video, webcams or streams, so both her photo test and her live camera are covered. In Platform, it addresses Platform Predict and dedicated endpoints. In code, it covers the Python method and the CLI command:

```python
model.predict()
```

```
yolo predict
```